A developer scripting nightly release-note drafts in Bash is assembling a raw HTTP call to Claude on Amazon Bedrock. She isn't sure where to name the model or what the payload should contain.

On the `bedrock-runtime` endpoint, the model is chosen by the URL. The path has the form `/model/{model-id}/invoke`, so Claude Opus 5.6 in `us-west-2` is reached at:

```text
https://bedrock-runtime.us-west-2.amazonaws.com/model/global.anthropic.claude-opus-5-6/invoke
```

The JSON body, passed to cURL with `-d`, holds three fields: `anthropic_version`, `max_tokens` and `messages`.

```json
{
  "anthropic_version": "bedrock-2023-05-31",
  "max_tokens": 1024,
  "messages": [{"role": "user", "content": "Hello, world"}]
}
```

To try another Claude model, she edits the ID in the path. Claude Opus 5.6 also needs her account to meet its data retention requirement, because it is a Covered Model.